After retiring a staging workspace, the engineer behind a parking-spot finder wants to stop exporting its telemetry and then delete the old collector entry. The cleanup script holds a Console Admin API key and plans two Admin API calls:

```
DELETE /v1/organizations/telemetry_destinations/{destination_id}/workspaces/{workspace_id}
DELETE /v1/organizations/telemetry_destinations/{destination_id}
```

Neither works with that key. Adding, changing, or deleting an OpenTelemetry destination, and adding or removing the workspaces it covers, are sensitive actions that stay closed to a Console Admin API key. Turning on the API key exception, **Allow API keys to perform sensitive actions**, doesn't open them, because this key doesn't belong to a user or service account.

The engineer should run the cleanup with an access token that has the `org:admin` scope. Where a tool accepts nothing but an API key, a personal key or service account key scoped to the organization can be used while the exception is on.